Between reading a file and returning it to Claude, a `view` handler may have one more step: cutting the contents down to a configured number of characters. The developer's code performs that cut, since the Claude API text editor tool runs client-side. The step applies when the tool configuration contains a length setting, such as a limit of 10000. That setting is the optional `max_characters` parameter, which requires `text_editor_20250728` or a later version of the tool.